**Sizing a Claude eval to see the improvement you want**

A set of inputs can be comfortable to review and still be too small to reveal a modest gain in a Claude app's score. A developer hoping to detect a five-point improvement needs enough resolution for five points, whatever number of cases is pleasant to read. This consideration applies when the eval will later guide rounds of changes to the app, a practice known as hill-climbing, and it should shape the size from the start.